**`POST /` and `GET /events` in the two-way `webhook.ts` Claude Code channel**

`POST /` and `GET /events` are the two HTTP routes of `webhook.ts`, an example two-way channel for Claude Code written in TypeScript. A channel is an MCP server that pushes events into a session, and the feature is in research preview. `POST /` receives inbound chat. `GET /events` streams Claude's outbound replies using Server-Sent Events (SSE). The example listens on port 8788, and this command follows the reply stream live during local testing:

```bash
curl -N localhost:8788/events
```